A museum's audio-guide scripts are maintained by a service pinned to `claude-sonnet-4-6`. The developer wants Claude to edit the script files directly and needs to know whether that forces a model change now or blocks one later.

Direct editing comes from the text editor tool (`str_replace_based_edit_tool`) in the Messages API, and `claude-sonnet-4-6` supports it. The supported models are:

- Sonnet: `claude-sonnet-5-6`, `claude-sonnet-5-5`, `claude-sonnet-5`, `claude-sonnet-4-6`
- Opus: `claude-opus-5-6`, `claude-opus-5-5`, `claude-opus-5`, `claude-opus-4-8`, `claude-opus-4-7`, `claude-opus-4-6`, `claude-opus-4-5-20251101`
- Haiku: `claude-haiku-5-5`, `claude-haiku-4-5-20251001`
- Fable: `claude-fable-5-2`, `claude-fable-5-1`, `claude-fable-5`
- Mythos: `claude-mythos-5-2`, `claude-mythos-5-1`, `claude-mythos-5`, `claude-mythos-preview`

He leaves the `model` value alone and adds `{"type": "text_editor_20250728", "name": "str_replace_based_edit_tool"}` to `tools`. His service carries out the file commands itself, because the tool is client-side.